A sales representative clears out old conversations every Friday to keep her sidebar tidy. A teammate asks whether deleting a chat also erases the record of how Claude sorted it when choosing a model.

It doesn't erase all of it. Their Enterprise organization uses Auto, the model router in unified Claude, a beta feature that reads a new chat's first message and picks a model and effort level. The router's classification of the chat is stored in two places: with the chat itself and in Anthropic's usage records. If the chat is deleted, the classification stays in those usage records. The routing request is handled separately: Anthropic keeps it and its answer for 28 days even after deletion, and longer if it is flagged for safety, under a legal hold, or covered by an agreement that sets a longer period.